# Worked Example: Setting Up a Workspace Through the Claude API

An administrator wants a new workspace with one member of the organization, one service account and a rate-limit override. The Claude API's Organization endpoints cover each part.

The administrator first checks the existing workspaces with List Workspaces, then calls Create Workspace:

```
GET  /v1/organizations/workspaces
POST /v1/organizations/workspaces
```

Next comes the person. List Users shows the organization's members, and Get User retrieves a single member by user ID:

```
GET /v1/organizations/users
GET /v1/organizations/users/{user_id}
```

Create Workspace Member follows, and List Workspace Members on the same path lists the workspace's members:

```
POST /v1/organizations/workspaces/{workspace_id}/members
GET  /v1/organizations/workspaces/{workspace_id}/members
```

Service accounts have their own collection under the workspace. An Admin API key is not accepted there, so the administrator needs an OAuth access token with the `org:admin` scope. A workload identity federation rule is one way to get it, and this administrator uses the other:

```
ant auth login --scope org:admin
```

With that token, a `POST` creates the service account workspace member and a `GET` lists the workspace's service account members:

```
POST /v1/organizations/workspaces/{workspace_id}/service_accounts
GET  /v1/organizations/workspaces/{workspace_id}/service_accounts
```

Rate limits come last. List Workspace Rate Limits shows the workspace's rate limits, and Set Workspace Rate Limits sets overrides for one rate-limit group:

```
GET  /v1/organizations/workspaces/{workspace_id}/rate_limits
POST /v1/organizations/workspaces/{workspace_id}/rate_limits/{rate_limit_id}
```

If the override is no longer wanted, the same `POST` endpoint clears it.